**What `local_execution_settings_changed` covers**

The `local_execution_settings_changed` array of the Compliance API's `claude_desktop_deployment_configuration_updated` activity (`GET /v1/compliance/activities`) reports changed paths, never values, from the Claude Desktop deployment configuration. Its coverage includes:

- **Settings naming something on members' machines:** a credential helper program, a local MCP server's command, arguments or environment helper, a headers helper, a cloud SDK directory, file, CLI or named profile.
- **Settings deciding what may run there without asking or where it may connect:** a managed server's tool permissions and sign-in mode, the local-server and always-allow switches, extension loading and signing, auto mode, the disabled built-in tools, the workspace egress allowlist.